# Choosing how much code a Zoom SDK callback needs

The partner-built Zoom plugin in `anthropics/knowledge-work-plugins` includes a Virtual Method Implementation Guide for the Zoom Meeting SDK on Windows. A listener is a C++ class that implements an SDK interface such as `IAuthServiceEvent` or `IMeetingServiceEvent`, and every pure virtual method of that interface must be implemented. The guide offers three patterns for writing those required methods.

**If the app has no use for the event, write an empty stub.** `onLogout()` never fires in an app that doesn't use user login, and `onAICompanionActiveChangeNotice` can stay empty when AI Companion status doesn't matter.

```cpp
void AuthServiceEventListener::onLogout() {
}

void MeetingServiceEventListener::onAICompanionActiveChangeNotice(bool bActive) {
}
```

**If the goal is to see when a callback fires, log it.** This is the pattern the guide recommends for debugging, and a single `std::cout` line is enough.

```cpp
void AuthServiceEventListener::onZoomIdentityExpired() {
    std::cout << "[AUTH] Zoom identity expired! Need to regenerate JWT token." << std::endl;
}

void MeetingServiceEventListener::onMeetingStatisticsWarningNotification(StatisticsWarningType type) {
    std::cout << "[MEETING] Statistics warning: " << static_cast<int>(type) << std::endl;
}
```

The first message tells the developer that the JWT token needs regenerating. The second casts the warning type to `int` before printing it.

**If the callback is important to the app, implement it fully.** The guide's example is `onMeetingStatusChanged(MeetingStatus status, int iResult)`, written as a `switch` with cases for `MEETING_STATUS_IDLE`, `MEETING_STATUS_CONNECTING`, `MEETING_STATUS_INMEETING`, `MEETING_STATUS_ENDED` and `MEETING_STATUS_FAILED`. A `default` case logs any other value as an unknown status.